**Q: When Claude builds a DCF with the dcf-model skill, where does it get the numbers from first?**

A: The dcf-model skill, part of the model-builder plugin in Anthropic's financial-services GitHub repository, gives Claude a ranked order for gathering data for a discounted cash flow (DCF) valuation. MCP servers come first, if any are configured, because they supply structured financial data from providers like Daloopa. Second is whatever the user hands over, namely historical financials from their own research. Web search or fetch ranks third and is used when needed for current prices, beta, debt and cash. The top rank is conditional: it applies only when an MCP server has actually been set up.